Flaky tests are triaged overnight by an agent on Claude Haiku 4.5 that reruns suites through a tool. One run returns three lines and the next returns thousands, so the developer wonders how the model could judge whether another rerun will fit.

Context awareness covers this automatically. After each tool call, the Claude API injects an update on remaining capacity:

```xml
<system_warning>Token usage: 35000/200000; 165000 remaining</system_warning>
```

In this example 35,000 of the 200,000 tokens are used and 165,000 are free. With these figures Claude Haiku 4.5 can manage the job against the space that is left without guessing. The developer enables nothing and never writes the tag.

Only Claude Haiku 4.5 and Claude Sonnet 4.5 (retired on Anthropic-operated platforms) get these updates. Moving the agent to any other model removes them; task budgets, in beta, give supporting models an explicit budget.